**I'm building a coding playground where strangers' code runs in Claude Managed Agents sandboxes that I host. What layout limits the damage from one bad user?**

Consider a separate workspace and environment for each trust boundary, which in your playground could be each user. The reason lies in the environment service key (`ANTHROPIC_ENVIRONMENT_KEY`): it is scoped to one environment's work queue. With everyone sharing an environment, that key reaches every session in it. With one environment per user, a key reaches that user's sessions and no others.

Claude Models on Google Cloud (Anthropic managed) works differently. There the worker's IAM role applies to all workspaces in the Google Cloud project, so extra workspaces don't narrow its reach; use a separate project per untrusted workload. Self-hosted sandboxes are in beta.